**Troubleshooting: the agent forgot a requirement even though the memory tool is on**

*Applies to agents on the Claude API that use both compaction and the memory tool.*

**Symptom.** An agent plans a conference over many hours. At the start you said that the venue needs wheelchair access. After a compaction, the step that swaps older messages for a summary from Claude, the agent proposes a venue with no wheelchair access.

**Diagnosis.** Look at the notes in the memory folder, where the memory tool keeps files outside the conversation. If you find notes on the budget and none on access, the requirement was never saved. Memory can return only what was stored in it. A detail that was never saved and that the summary also left out is lost.

**Fix.** Tell Claude which details to save. The system prompt is one place to do it:

```text
Save each rule and decision for this task in memory.
```

**What is not the cause.** The trouble is not a missing reminder to read the notes. With the memory tool in your tools list, the API adds text to Claude's system prompt that opens with "IMPORTANT: ALWAYS VIEW YOUR MEMORY DIRECTORY BEFORE DOING ANYTHING ELSE." That text also directs Claude to record progress during the task, since its context window might be reset at any moment.

Compaction replaces the older messages and leaves the system prompt alone, so this instruction is still present afterward. You therefore don't need code that resends notes after each compaction, and in this case resending would not help, because no note mentions access. Once the requirement is saved, Claude can view the note after a compaction and your code returns its text.